**Reading "41280.000000" as money**

The value `"41280.000000"` in a Claude Enterprise per-user cost row means 41,280 cents, or $412.80, and `"51600.000000"` means $516.00. Code reading the legacy `GET /v1/organizations/analytics/user_cost_report` response has to parse these strings as decimals and divide by 100 to get US dollars, since the unit is fractional cents. The figure after discounts but before credits is in `amount`, and the list price before discounts is in `list_amount`.

```json
"amount": "41280.000000",
"list_amount": "51600.000000",
"currency": "USD"
```